**We run `claude-fable-5-1` in production. I saw the word "legacy" next to it. How long before it disappears?**

The earliest possible retirement date for Claude Fable 5.1 is September 1, 2027. Anthropic commits to retiring it no sooner than that, which is one year after its release on September 1, 2026. Treat that date as a lower bound: it tells you how early retirement could come, not that it is scheduled for that day. The model's lifecycle status today is "Active (legacy)", meaning it is still available even though Claude Fable 5.2 has become the current Fable model. You have room to plan and test a move to Fable 5.2.